**Handover note: our writing assistant on Claude Fable 5**

Welcome to the project. Two things confused me when I started, so I am writing them down for you.

**The model has a different identifier on Amazon Bedrock.** We call Claude Fable 5 from more than one platform, and the string depends on where the request goes:

| Platform | Model ID |
| :---- | :---- |
| Claude API | `claude-fable-5` |
| Microsoft Foundry | `claude-fable-5` |
| Claude Platform on AWS | `claude-fable-5` |
| Amazon Bedrock | `anthropic.claude-fable-5` |
| Amazon Bedrock (bedrock-runtime) | `global.anthropic.claude-fable-5` |

Both Google Cloud offerings, Google managed and Anthropic managed, also use `claude-fable-5`. You will hear teammates speak of IDs, aliases and pinned snapshots. All three are part of how Claude Platform names models, so read "Model IDs and versioning" (platform.claude.com/docs/en/about-claude/models/model-ids-and-versions) to learn how each one works before you edit a model string.

**Product managers compare our assistant with claude.ai.** When they ask what Claude Fable 5 is told there, you can show them, because that system prompt is published. Open the Claude Platform release notes, go to the system prompts overview, and find the entry for this model. The direct link, with its anchor, is:

```
https://platform.claude.com/docs/en/release-notes/system-prompts/overview#claude-fable-5
```

State its scope whenever you share it: this is the prompt that Claude Fable 5 uses on claude.ai and in the Claude apps.

One planning item remains open. Claude Fable 5 was released on June 9, 2026 and is now a legacy model, and a migration guide describes what changes when moving to Claude Fable 5.2.